Turning a customer-managed key (CMEK) back on, or restoring Anthropic's access to it, is the fix after the key was revoked or disabled on Claude Platform. It doesn't replay earlier work: requests that failed in the meantime aren't retried. The CMEK is the key in your own key management service under which Anthropic encrypts your data, and access comes through Enterprise Frontier Safeguards, which is in beta, or Enterprise Data Controls.